The ICD-10 integration, which gives access to ICD-10-CM and ICD-10-PCS codes, is installed in Claude Code as a plugin. Run these two commands in order:

```
/plugin marketplace add anthropics/healthcare
/plugin install healthcare@healthcare
```

Then restart Claude Code and run `/mcp` to verify that the ICD10 Codes server is connected.